**Resumable Messages qualify for ZDR, so if I enable them on Message Batches or in message threads, those requests become ZDR-eligible too, correct?**

That's a mistaken inference. Message threads and Message Batches aren't eligible for zero data retention (ZDR), and this holds with or without Resumable Messages.

Resumable Messages is the Claude Platform beta that lets one assistant turn continue over several requests with a resumption token, and it is ZDR-eligible in itself. Its eligibility doesn't transfer to the features you combine it with. A Message Batch that uses resumption is still ineligible for ZDR, exactly as one without it is, and the same is true of a message thread.